**`weatherToolAnnotations`**

`weatherToolAnnotations` is the annotations object shared by `get_alerts` and `get_forecast` in the example Model Context Protocol (MCP) weather server for the TypeScript MCP SDK 2.0.0 or higher. Both tools only read data, and they read it from an outside service, the National Weather Service API.

```typescript
const weatherToolAnnotations = {
  readOnlyHint: true,
  destructiveHint: false,
  idempotentHint: true,
  openWorldHint: true,
};
```

Each `server.registerTool()` call passes the object in its `annotations` field. The values are hints for hosts (applications such as Claude for Desktop) and not guarantees, so a host should depend on them only for trusted servers.